**Q: Why does claude-for-legal's policy-diff skill make such a fuss when I exclude something from the review? I know what I left out.**

You know, but the flag is there for how the document would look later, in discovery. The policy-diff skill, which compares a regulatory change with an indexed policy library, reasons that a compliance artifact built on an undisclosed scope exclusion looks like concealment in discovery. In its words, the flag is the difference between "we scoped the review" and "we hid the problem." That is why the skill tells Claude to carry out the exclusion you asked for while attaching a permanent "⚠️ SCOPE LIMITATION" banner to the diff and to every downstream artifact.